To avoid copying code, Dmitri lets his survey-analysis plugin reach one level up into a sibling folder. One of his scripts runs `../common/clean.sh`, and a component path in his manifest starts with `..` as well.

Validation in the Claude plugin directory's developer portal blocks both. Every file used by a hook, an MCP server command, or a script must sit inside the plugin folder, the folder containing `.claude-plugin/plugin.json`, and every component path in `plugin.json` must point inside it. The report uses two titles:

- **Path climbs out of the plugin** for a `plugin.json` path with `..`
- **Command reaches above the plugin folder** for a path in a command or script that climbs out with `..`

Dmitri copies `clean.sh` into the plugin folder, rewrites both paths to stay inside it, pushes, and selects **Re-validate** on the **Source** step.